Friday's bulk run at a furniture retailer produces long buying guides through the Claude Message Batches API, and a scheduled job picks up the leftovers a full day after the batch ends. The developer assumed that the clock began when the batch finished.

For Resumable Messages (beta, header `resumption-2026-10-08`), the resumption token that continues a paused turn lives for 24 hours, counted from the moment its own response completes. A request that finished early in the batch has already used part of that time, so its token can expire soon after the batch ends. The fix is to drop the one-day wait and create the follow-up batch as soon as the results are available.

The processing time of the follow-up batch isn't a concern. The token has to be valid only at the point when the new batch is created.